Findings from helper agents reach the final report of a used-car inspection summarizer only after the lead agent rewrites them, and the mechanics want to see the originals. The developer's stopgap was to have each helper save a copy to a file and read the files afterwards.

The originals are already on the session stream in Claude Managed Agents (beta). Each agent in a multiagent session has its own thread, and `agent.thread_message_received` means that a message from another thread arrived on the thread whose stream carries the event. Its payload holds `from_session_thread_id`, `from_agent_name` and `content`.

On the primary stream (the session-level one, belonging to the coordinator), it means an agent sent the coordinator a report or a question. The app can list `content` by `from_agent_name`, keeping in mind that some of these messages are questions rather than completed findings.